**I want to override a rate limit for one workspace and I need a `rate_limit_id`. Where does that value come from?**

It comes from the Claude API's List Organization Rate Limits endpoint, `GET /v1/organizations/rate_limits`, in the beta organization API. Find the entry in `data` for the rate-limit group you care about, take that entry's top-level `id`, and pass it as `rate_limit_id` when setting the workspace's overrides for the group. Take care to pick the right field: each entry also contains `group.id`, which identifies the group itself, while `rate_limit_id` takes the entry's `id`. Since entry ids differ between organizations, look the value up in the organization that you're configuring.